**Q: I only denied reading a path, not editing it. Why is Claude Code refusing to change or even create a file there?**

A `Read` deny rule in your permission settings also stops the Edit and Write tools on matching paths, and that includes creating a new file. Both tools change content that Claude has to be able to read back, so Claude Code rejects the call before touching the file:

```text
File is covered by a Read deny rule in your permission settings and cannot be edited.
```

For Write, the message ends with `and cannot be written`. Edit has been blocked this way since v2.1.208 and Write since v2.1.228. The NotebookEdit tool is an exception, as `Read` deny rules don't cover it.